**`Claude Code on <host> had no working credentials`**

`Claude Code on <host> had no working credentials` is a resume error in Claude Desktop SSH remote sessions, and the user fixes it in two steps. The user signs in again on the host, then selects **Try again**. On a host that starts Claude Code through a launcher, the sign-in can be, for example, the company sign-in behind the launcher's credential.